A finished-looking design whose hero image is a generic landscape of clouds and hills, rather than the owner's product photo, can result from a bad value in a Canva autofill image field. Four kinds of value cause it: an empty string, a file path, a URL, and a stale or invalid `asset_id`. Canva raises no error for any of them and falls back silently to the template's default placeholder graphic. Anthropic's small-business plugin documents this in the gotchas file of its social-content-engine skill.